**Worked Example: One Contact Through Amazon Q in Connect**

This walkthrough follows a hypothetical support contact through Amazon Q in Connect, the Claude-powered customer service assistant of Amazon Connect, using the capabilities that Anthropic's case study lists. The product targets two problems: customers need immediate answers without long waits, and agents need to handle complex requests efficiently while maintaining quality, though they spend significant time searching documentation and disparate applications.

1. **The customer opens a self-service conversation.** Instant, conversational self-service is available across multiple channels. Real-time response analysis automatically identifies the customer's intent.

2. **The request is ambiguous.** Natural language understanding helps disambiguate the issue, and multi-turn disambiguation clarifies the need through dialogue.

3. **The assistant answers.** Its responses and recommendations are personalized from the customer's history and context. The business can customize prompt templates for its own voice, policies and workflows. According to the case study, customers get instant responses in place of a 30-minute wait for answers.

4. **The issue needs a person.** Amazon Q in Connect hands the customer off seamlessly to an agent.

5. **The agent works with real-time AI assistance.** Automated documentation search surfaces relevant information. The agent also receives suggested responses based on the customer's context and history, along with recommended actions to take.

At this last stage, the case study says, the customer is speaking with someone better equipped to help thanks to AI assistance, and avoids transfers and repeat explanations.